A theater ticketing company renamed a repository from `acme/seats` to `acme/seating`, then to `acme/seatmap`. Another repository later claimed `acme/seating`. A config written between the renames still says `acme/seating`, and the developer expects an error to catch it.

No error may come. In the Claude Tag API (beta, Claude Enterprise only), a Bundle, which grants repository access to Slack channels or workspaces, stores each repository's name as of the last change to its list. If that stored name wasn't updated between the two renames, the middle name is accepted, provided you're allowed to add the repository that took it.

Wildcards have a similar case: an `owner/*` entry is accepted when another connected GitHub organization took that name and you may add it. Either way, access goes to the new holder, and the renamed repository or organization is removed if omitted. Check Get Bundle Repositories for current names first.